Which business actually holds the agreement with you? That question decides whether a hit makes your customer ("end customer") eligible for zero data retention (ZDR) on Claude Platform. If the domain is found, the listed legal name must be that business. If only the legal name is found, verify first that it's the same company. A customer with no hit isn't eligible this way, though you can apply criteria that Anthropic has approved in writing and should check again with each new version. These are the outcomes of matching against Anthropic's ZDR eligibility list.